A farm irrigation planner is moving its Claude calls to a cloud provider, and the developer expects to leave the Rust crate behind and write requests to the provider from scratch.

The Anthropic Rust SDK (in beta) already includes a client for each cloud platform. Using one takes two steps: turn on the platform's Cargo feature, then import its module from `anthropic::platforms`. For Claude Models on Google Cloud (Google managed), both the feature and the module are named `vertex`.

```bash
cargo add anthropic --features vertex
```

```rust
use anthropic::platforms::vertex;

#[tokio::main]
async fn main() -> anthropic::Result<()> {
    let client = vertex::ClientBuilder::from_env()
        .region("global")
        .project("my-project")
        .build()?;
    Ok(())
}
```

The `vertex` module supplies its own `ClientBuilder`, where the region and the project are set.